# Worked Example: Planning a Refactor by Voice in Claude Desktop

Priya, on a Max plan, wants Claude Code to restructure a large module in a local session of Claude Desktop's Code tab.

**1. Check the starting mode.** A permission mode sets when Claude asks before editing files or running commands. Her project's `.claude/` settings define `permissions.defaultMode`, the key that sets the default for new local sessions. Last week she picked Accept edits in this folder, and a mode picked in a local session is remembered per folder and outranks the project's `defaultMode`. A new local session can nonetheless start in a `defaultMode` from `~/.claude/settings.json` or managed settings, so she checks the mode before sending anything.

**2. Switch to Plan.** The job is complex, so she selects Plan (`plan`), in which Claude reads files and runs commands to explore, then proposes a plan before starting. Picking Plan affects this session only.

**3. Call Claude.** Voice calls are in public beta on Pro, Max, Ultra, and Team plans. Her prompt box shows the **Talk to Claude** button, five vertical bars tallest in the middle, so she clicks it and describes the refactor. Claude answers out loud and passes her requests to the session.

**4. Approve on screen.** The plan arrives during the call. Plan approvals and permission prompts are answered on screen, so she approves it there.

**5. Execute.** The recommended next step is Accept edits or Manual. Priya wants to approve changes herself and chooses Manual (`default`), where Claude asks before edits and commands and shows a diff to accept or reject. She clicks **End call** to hang up.